`cache_control` sets a prompt-cache breakpoint at a tool definition in the Claude Messages API. It should not go on a client toolset entry (`computer_toolset_20260801` or `browser_toolset_20260801`) whose members use `defer_loading`, the setting that loads them on demand through tool search. Deferred definitions fall outside the cached prefix, so the breakpoint belongs on a tool that is not deferred.